The Model Context Protocol (MCP) occupies the middle position between two groups. On one side are AI applications: chat interfaces, IDEs and code editors, and other AI applications. On the other side are data sources and tools: data and file systems, development tools, and productivity tools. MCP is the standardized protocol between them, and data flows in both directions on each side.